A workspace in an already connected Slack Enterprise Grid can't be added to Claude Tag by hand while Claude Tag read-only mode is active, but it gets set up automatically the first time Claude is used in it, which the mode permits. Connecting a new Slack workspace or Grid stays possible too, for an organization owner. Read-only mode goes with the Claude Tag API, a beta restricted to Claude Enterprise organizations.